An agent defined with the bare string `"claude-opus-5-6"` has nowhere in that value to state an effort level. In the Claude Managed Agents beta, the way to add one is to replace the string with an object, moving the model name into `id` and placing `effort` next to it. Speed and inference geography follow the same route, through the optional keys `speed` and `inference_geo`. The field being changed is `model`, which CreateAgent requires as either a string or `{id, speed?, effort?, inference_geo?}`.